Cloudflare's network carries the transport for MCP tunnels on Claude Platform, a research preview for calling private Model Context Protocol servers. Cloudflare cannot read request or response payloads, because the proxy in your network terminates inner TLS (the encryption from Anthropic's back end) using a certificate that only you hold. Cloudflare does receive connection metadata.